**The `--version` flag on MCP Tunnels upgrades**

`--version` pins which chart release `helm upgrade` applies, and it belongs on every upgrade of MCP Tunnels (private beta). If it is missing, Helm fetches the latest chart version in the registry, and that may differ from the one you reviewed. This upgrade stays on version 0.1.0:

```shell
helm upgrade mcp-tunnel \
oci://us-docker.pkg.dev/anthropic-public-registry/charts/mcp-tunnel \
--version 0.1.0 \
-n mcp-tunnel \
-f values.yaml
```